Whether Skills API requests to the Claude API get the current response shapes or the beta ones depends on one request header, and an SDK may be sending it without the code asking for it. On Ruby SDK releases before 1.67.0, for example, calls through `client.beta.skills` carry it even with no beta names supplied. Only releases that no longer send it make staying on that namespace viable for a migration. Switching calls to `client.skills` is the SDK way to perform the first migration step: ceasing to send `anthropic-beta: skills-2025-10-02`.